**Q: After I update an organization webhook endpoint in the Claude API, what comes back? Just an OK, or the endpoint itself?**

A successful `POST /v1/organizations/webhooks/{webhook_endpoint_id}` returns status 200 with a `BetaOrganizationWebhookEndpoint` object, which represents a webhook endpoint belonging to the organization instead of a workspace. With placeholder values, the response looks like this:

```json
{
  "id": "id",
  "created_at": "2019-12-27T18:11:19.117Z",
  "description": "description",
  "disabled_reason": "disabled_reason",
  "enabled_events": ["external_key.failed"],
  "name": "name",
  "state": "disabled",
  "updated_at": "2019-12-27T18:11:19.117Z",
  "url": "url"
}
```

You'll get `404` instead if the beta header `anthropic-beta: webhooks-2026-10-07` is missing or Anthropic hasn't turned the feature on for your organization. Organizations with HIPAA readiness enabled can't use this beta.